A user who types "Create a coverage initiation report for Tesla" is meant to get a question back, not a finished document. The instruction to Claude is to hold off on all work, make no assumption about the starting point, present the 5 separate tasks that make up the equity research report and let the user choose one. This handling of whole-report requests is defined by the initiating-coverage skill in the anthropics/financial-services GitHub repository.